Two environments, one edit: a language-school platform runs self-hosted Claude Managed Agents on Docker Compose for staging and on Kubernetes for production. Its lesson-building agent needs a new dictionary service, so the operator adds that hostname to the list of permitted sites in both places and wonders whether saving the files is enough.

It is not. The list is the server's `egress.allowed_hostnames` setting, which names the only hosts that the egress gateway, the proxy between sandboxes and the internet, connects to. After a host is added, the change must be applied.

On Docker Compose, where the hosts are listed with commas in `CMA_EGRESS__ALLOWED_HOSTNAMES` in `.env`, the operator runs:

```bash
docker compose up -d
```

On Kubernetes, the operator follows the procedure for applying a change to the settings file. Entries must be exact public hostnames, with no wildcards.